**Deny rules for Claude Desktop's own tools**

Permission deny rules in Claude Code's managed settings are how an administrator stops Claude from using the tools that Claude Desktop adds to sessions in its Code tab. Desktop supplies those tools through its own MCP servers, so each rule names one of those servers, such as `mcp__terminal`. The rules go in the managed settings that reach the session in question. Two other keys, `allowedMcpServers` and `deniedMcpServers`, look relevant but can't block Desktop's own tools.

```json
{
  "permissions": {
    "deny": ["mcp__terminal"]
  }
}
```